Halfway through a ticket for safeguard storage, a cloud engineer at a grocery-delivery company has two blank fields: provider and region. The Claude workload is an internal demand-planning assistant, and the company has accounts on both AWS and Google Cloud.

For Enterprise Frontier Safeguards (EFS, in beta) on Claude Platform, either cloud can hold the bucket, and the account and region should be chosen before setup starts. On Amazon S3, the bucket goes in one of the supported AWS regions, and Anthropic recommends `us-east-1`. On Google Cloud Storage, it goes in a supported region, and the bucket and its project have requirements to check.

Choosing S3 adds one item to confirm. If the company's AWS organization blocks outside accounts with resource control policies (RCPs), the engineer should ask early for an exception for Anthropic's AWS account.